Knowing which prompt produced a given past run requires a history of the prompt itself. Claude can keep that history if it is told to store every revision of the instruction document under a version number and attach a single line describing the change. Field marketer Adam Ward of Anthropic recommended this habit in his August 24, 2026 article about the weekly sales digest he built with Claude Code.